`differentiation.json` is the content file of Anthropic's `k12-lesson-differentiation` skill, from the k12-teacher-skills repository. When the skill renders a lesson as Claude Docs and Design pages, everything in a document goes into its Doc or onto its pages, and shared wording is used word for word. The file's blocks say what a thing is, not how it looks. A `workspace` block, for example, just means room to write, so Claude is told to design each block in whatever way serves the page.